# The Android Reference Map in the Zoom Plugin

Anthropic's knowledge-work-plugins repository on GitHub includes partner-built plugins for Claude. One of them is the Zoom plugin, which helps with planning, building and debugging Zoom integrations and routes a user to the right Zoom references without requiring the whole documentation tree to be read first. Among its reference files is an Android Reference Map for the Zoom Meeting SDK, stored at this path:

```
partner-built/zoom-plugin/skills/meeting-sdk/android/references/android-reference-map.md
```

The map names two places where the Android material lives. The docs are at https://developers.zoom.us/docs/meeting-sdk/android/, and the API reference is at https://marketplacefront.zoom.us/sdk/meeting/android/index.html.

Both sites were crawled, and the map records how much was captured in what it calls a crawl coverage snapshot. The docs account for `70` captured pages. The API reference is much larger, with `1003` captured pages, more than fourteen times the docs count. These numbers describe the capture as the snapshot recorded it.

To give a way into the larger collection, the map lists its key API entry pages:

```
index.md
annotated.md
classes.md
files.md
hierarchy.md
functions.md
functions_*
functions_func_*
functions_vars_*
```

Six of these are single file names: `index.md`, `annotated.md`, `classes.md`, `files.md`, `hierarchy.md` and `functions.md`. The other three are patterns ending in an asterisk. The map pairs `functions_*` with `functions.md` in one entry, while `functions_func_*` and `functions_vars_*` each have an entry of their own.